When a Slack channel should drop its own instructions for Claude and use just the inherited ones, the update must name the setting explicitly, because anything omitted stays as stored. The same holds for returning a workspace's setting to inheritance. The beta Claude Tag API, for Claude Enterprise organizations only, does this with `null`, written `None` in Python. The returned channel then shows no instructions.

```python
client = anthropic.Anthropic()

client.beta.organization.claude_tag.slack_channels.update(
    "slch_011CZkZmRt4vNq8sHbYw2KdX",
    settings={"instructions": None},
)
```